**Migration guide: replacing manual Console lookups with API calls**

Teams running Linked billing, part of the Claude Platform OAuth Beta Service, often begin by reading each customer's usage on the User profiles page of the Claude Console. The Usage and Cost Analytics API lets a back end fetch usage for each user profile, the record that represents a customer in your organization.

**What stays the same.** The API counts requests you pay for and requests your customer pays for, just as the Console does.

**Step 1: get the right credential.** Use an Admin API key or an OAuth access token with the `org:admin` scope. The operator service account your app already has is the wrong choice, since its federation rule grants `workspace:developer` by default. Adding `org:admin` to that account would open the whole Admin API to it, so leave its scope unchanged.

**Step 2: shape the query.** Call the usage endpoint or the cost endpoint. Make `user_profile_id` the only grouping and omit `time_bucket_width`. The result holds one row for each profile.

**Step 3: handle absent customers.** A profile with no usage in the time range gets no row. If your report must list every customer, start from your own customer list and match the rows to it.

**Step 4: handle the row with no profile.** A row may have a null `user_profile_id`. It holds usage that named no profile along with usage metered outside requests, such as code execution container time. A lookup by profile ID finds no customer for it, so give it a separate line in the report.